**Q: I'm tired of approving Claude's use of my calendar over and over in Slack. Can it remember my answer, or do I have to set that channel by channel?**

It can remember, and one saved choice covers every channel. When Claude Tag shows the prompt asking to use your personal connectors (the tools on your own claude.ai account), select the **Use this choice for future requests** checkbox first, and then choose **Allow** or **Allow with review**. The order matters: tick the box before you make the choice. After a choice is saved, Claude starts a task you @-mention it for without showing the prompt. You can change the saved answer later on the **Home** tab of the Claude app in Slack.